An agent configuration is the resource in Claude Managed Agents that bundles a model, a system prompt, tools, MCP servers and skills into one reusable, versioned definition. A developer creates it once and references it by ID when starting each session. Its release status is beta, and the status does not vary with the value of the `model` field. An agent built on `claude-opus-5-6`, one built on `claude-sonnet-5-6` and one built on `claude-haiku-5-5` are all using a beta feature.